Warehouse supervisors use a restocking assistant built on the Claude API. They ask a question, walk off to check a shelf, and come back well before an hour has passed. The developer wants the large cached prompt to survive those pauses and assumes that paying for the longer cache lifetime is the only way.

There is a second option: a keep-alive request sent with `max_tokens: 0` during the pause to keep the prompt cache entry warm. The comparison is about price. The 1-hour cache duration writes at 2x base input price, against 1.25x for the default duration. For pauses well short of an hour, the keep-alive on the default duration can beat the 1-hour duration. The cache-read rate differs by model, and the keep-alive's advantage is larger on models whose cache reads are cheapest, so the developer should compare using the rate of the model in use.